Farah is writing onboarding notes for a distributed team. Some colleagues live in the terminal, some prefer a desktop window, and one mostly has a phone to hand. All of them want Claude Code work that continues when their own computer is closed.

What they need is a cloud session, a Claude Code session that runs on cloud infrastructure rather than on the user's machine. There are five places to start one:

- claude.ai/code
- the Claude mobile app
- the Desktop app with **Cloud** selected
- the command `claude --cloud`
- a cloud scheduled task

Farah adds a note for Desktop app users about the selection. With **Cloud** selected they get a cloud session, while **Local** gives them a local session instead.